**Worked example: an afternoon of bookkeeping with the Orla connector for Claude**

Orla is a bookkeeping service, and its connector for Claude can write exactly four things. It records a transaction; it corrects the category, payee or note on a transaction; it sets a budget's limit; and it records a shared expense. Among its 18 tools are `orla_book_transaction`, `orla_amend_transaction`, `orla_set_budget` and `orla_add_shared_expense`, whose names correspond to those four writes. The following requests show where the limits fall.

*Recording a purchase.* A user asks Claude to record a cash payment for office supplies. This is one of the four writes. Suppose the call has to be retried. Every write through the connector takes an idempotency key, a value that identifies one intended write, so the retried call cannot become a second transaction.

*Fixing a label.* The user notices the purchase sits in the wrong category and asks for a correction. Category, payee and note are the three things the connector can correct on a transaction, so the request is within scope.

*Changing the figure.* Next the user asks to alter the amount. This cannot be done. In Orla, a transaction's amount, date and account are never editable by anyone, and the listing gives the reason: "an amount is what actually moved."

*Budgets and shared costs.* Finally the user raises the limit on a budget and records a dinner split with a friend. Both are supported writes, and each takes an idempotency key like the others.

For reviewing the results, the connector also offers listing tools such as `orla_list_transactions`, `orla_list_budgets`, `orla_list_shared_expenses`, `orla_list_categories`, `orla_list_accounts` and `orla_list_payments`.